Property descriptions at a real-estate portal are drafted by Claude Opus 5.5 on Claude Models on Google Cloud (Google managed), from a large cached style guide. A developer wants refused drafts retried on another model without paying the cache-write price for the guide again, and has copied `server-side-fallback-2026-07-01` from a friend's Claude API project.

Fallback credit, in beta on the Messages API, handles the billing side: the retry sends the refusal's `fallback_credit_token`, and what the first model read from its cache is billed at the read price. The copied header needs replacing. On Claude Models on Google Cloud (Google managed), Amazon Bedrock and Amazon Bedrock (bedrock-runtime), the required beta header is `fallback-credit-2026-07-01` or `fallback-credit-2026-06-01`. Neither `server-side-fallback-2026-07-01` nor `server-side-fallback-2026-06-01` is among the options there. On these platforms the token is bound to the caller identity, as there are no workspaces.